**New linked workspace for an EFS customer**

A linked workspace is a workspace used exclusively for one of a platform's customers under Enterprise Frontier Safeguards (EFS) on Claude Platform. When the customer has none yet, the platform creates a new one and moves any existing traffic to it. In the Claude Console, follow **Create workspace** on the Workspaces page and select **Use this workspace exclusively for one of your customers** and **Enterprise Frontier Safeguards**. A customer who already has a linked workspace follows a separate procedure.